**Worked example: reading a Google-managed data controls update in the Claude Compliance API**

Suppose `GET /v1/compliance/activities`, the Claude Compliance API's activity feed, returns the entry below. The `actor` and other common fields are omitted, and values in angle brackets are placeholders.

```json
{
  "type": "platform_google_managed_project_data_controls_updated",
  "gcp_project_number": "<project A number>",
  "updates": [
    {
      "type": "cmek_external_key_id",
      "region": "us",
      "previous_value": "<old External Key ID>",
      "current_value": "<new External Key ID>"
    },
    {
      "type": "storage_bucket",
      "region": "us",
      "previous_value": "<project B number>",
      "current_value": "<project B number>"
    }
  ]
}
```

Start with the top level. This is a PlatformGoogleManagedProjectDataControlsUpdated object, which says that the Google-managed data controls of a Google Cloud project were updated. `gcp_project_number` tells you which project, here project A. The optional `updates` array lists the changes that were applied.

Every item in `updates` names the setting in `type` (`cmek_external_key_id`, `storage_bucket` or `unspecified`) and the region code it applies to in `region`. `previous_value` is the setting immediately before the change and `current_value` is the setting immediately after it.

The first item reports that the customer-managed encryption key (CMEK) configured for `us` changed. Its two values are the IDs of the old and the new External Key.

The second item reports that the Cloud Storage bucket configured for `us` changed. Its values are the numbers of the Google Cloud projects that hold the old and new buckets. They match here because both buckets are in project B.

Had `us` held no value for a setting beforehand, that item would lack `previous_value`. An item lacks `current_value` when the region has no value after the change.